**Q: I uploaded our logo and typed our homepage on the Linked billing app's Appearance tab, then left. The logo stuck, but the homepage didn't. Why?**

The two fields save differently in the Claude Console. A logo is saved the moment it uploads, while the homepage on the **Appearance** tab is kept only after you click **Save changes**. Enter the homepage again and click that button.

If you swap the logo later, the file for a Linked billing (beta) app must be a square PNG or JPEG, from 256 to 2,048 pixels on each side, and 2 MB at most. A 512 × 512 PNG of 300 KB qualifies. A 128 × 128 icon is too small.